When a telecom's support conversation escalates, a handoff service takes over a Claude Managed Agents session that another team's app opened. The service needs to know whether the agent pauses for tool results or keeps going, and the developer has been maintaining a spreadsheet of which team does what.

The session itself holds the answer. Every session response has an `async_tools` field, which reports whether async tools are on. With `{"type": "enabled"}`, the agent can keep working and replying while calls run, and the client must answer calls accordingly. With `{"type": "disabled"}`, the agent does nothing else until its calls have results. The handoff service reads the field when it picks up a session, and since no session update changes the setting, the value stays the same.

One exception applies: a self-hosted Claude Managed Agents server omits the field, and reading it there throws an error in the Java, C# and PHP SDKs.